Priya runs platform engineering at a logistics company. Her team sets up its Anthropic organization's federation configuration by script, and she wants one step that adds a new rule and a second step that prints every rule already there, so that reviewers can compare the two.

The Anthropic TypeScript SDK covers both steps under `client.organization.federation.rules`, where `client` is the SDK's client object. The `create` method sends POST /v1/organizations/federation_rules and returns a `FederationRule`. The `list` method sends GET to that same path and returns a `FederationRulesPageCursor`. Each takes a params object as its only argument, with no ID in front of it.

```ts
// POST /v1/organizations/federation_rules -> FederationRule
const rule = await client.organization.federation.rules.create({ ...params });

// GET /v1/organizations/federation_rules -> FederationRulesPageCursor
const rules = await client.organization.federation.rules.list({ ...listParams });
```